A platform administrator named Kwame reviews a pull request for his company's Model Context Protocol (MCP) client. The author implemented an optional add-on to the protocol and announced it with a short unprefixed key and the value `true`.

Kwame points to the `extensions` field of `ClientCapabilities` in MCP 2026-07-28, which lists the optional MCP extensions that a client supports. Each key is an extension identifier, such as `io.modelcontextprotocol/oauth-client-credentials`. Each value is a settings object for that extension, and an empty object indicates support with no settings. Keys MUST follow the `_meta` key naming rules, and the prefix is mandatory. The pull request therefore needs two corrections: the full prefixed identifier as the key, and an object as the value.

```json
{
  "extensions": {
    "io.modelcontextprotocol/oauth-client-credentials": {}
  }
}
```